Adding one more beta to the `anthropic-beta` header halfway through a Claude API message thread (beta) gets the request rejected, because that set of betas must match the create request. The same holds for `model`, `tool_choice`, `thinking`, `context_management`, `output_config`, the top-level `cache_control`, the `skills` in `container`, and `mcp_servers` (each server's authorization token excepted). These fixed fields are resent unchanged on every request. Any difference returns HTTP 400 with a message listing the fields that differ, under the error code `thread_fingerprint_mismatch`.